Balyasny Asset Management (BAM), a global, multi-strategy investment firm, already had some teams running over 300 AI agents, according to its Chief AI Officer, Charlie Flanagan. He made the statement in an interview with Anthropic published September 17, 2026. Flanagan described these agents as "doing analysis over new data and information constantly." He named two benefits for the teams that run them: they get to insights faster, and they do not miss anything. The figure applied to some teams at the firm.